**A big launch is coming. Can I bump one workspace above everything else?**

*Launch week is next month and our production workspace on Claude Platform needs extra headroom. If I crank its limits way up, does it get more throughput than our organization normally allows?*

It won't. Workspace limits work in one direction only: they hold a workspace under the organization's limits and have no power to lift those limits. You can customize two kinds, a spend limit that caps the workspace's monthly spending and rate limits on its traffic, and both exist to guard against overuse and spread resources fairly among workspaces. So the useful move before launch is the opposite of what you planned. Lower the caps on less important workspaces, such as development, so they consume less of what the whole organization is allowed.